**Release walk-through: Anthropic's `ant` CLI from 2.21.0 to 2.23.0**

Three releases of the `ant` command-line tool shipped between 16 and 21 December 2026.

**2.21.0 (2026-12-16).** On the API side, this version added two caller types for Amazon Bedrock, IAM user and root user. It also brought telemetry destinations out of beta. Six days earlier, 2.19.0 (2026-12-10) had added `delivery_health.traces` to the beta telemetry destinations.

The worker commands gained a flag as well. `ant beta:worker poll` and `ant beta:worker run` began accepting `--allowed-root`, which names an additional directory for five file tools: `read`, `write`, `edit`, `glob` and `grep`. These directories add to `--workdir` and the session's memory stores and do not replace them.

```bash
ant beta:worker run --workdir /home/dev/job --allowed-root /home/dev/datasets
```

The path has to be absolute, and more directories mean more copies of the flag. A symlink or a `..` segment that leads out of the permitted directories still gets the path refused. Workers started without the flag behave as they did before.

**2.22.0 (2026-12-18).** This release had a single feature. The Workspace setting `safeguards_storage` gained the value `none`, which is for zero data retention.

**2.23.0 (2026-12-21).** Two model identifiers were added, `claude-opus-5-6` and `claude-sonnet-5-6`. The release also introduced the stop reason `schema_enforcement_failed`, thinking titles in beta, and support for Academy enrollments.